Drafting personalized outreach in Claude can begin with research done in the same conversation: looking into companies, finding contacts with their email and phone info, and pulling data like company size and funding. This sequence belongs to one of the interactive connectors, tools delivered in the chat by MCP Apps, that Anthropic announced on January 26, 2026. Its name is Clay.